An engineering lead at a small software firm has to write selection criteria for the AI model that will generate code in her product. She looks for a company that faced a similar decision and listed what it required.

Anthropic's case study on Vibecode, a phone-based app builder, records such a list. Vibecode needed a model that could reliably produce clean React Native code, which is what its apps' front ends are written in. The model also had to handle complex backend systems and orchestrate multi-file projects, all while maintaining consistency on mobile devices.

According to the case study, four Claude capabilities made it Vibecode's choice for production-quality mobile app development: code generation, multi-file reasoning, tool use, and agentic workflows. The lead can set Vibecode's requirements beside those four capabilities when she drafts her own criteria.